# The System Prompt, Tools and Skills of a Managed Agent

In the Claude API, an agent for Managed Agents is defined with `POST /v1/agents`, the Create Agent endpoint. It is in beta, and every request must send `managed-agents-2026-04-01` in the `anthropic-beta` header. Three optional body parameters describe what the agent is told and what it can use.

**`system`** is the agent's system prompt. Its value is a string or null, and the ceiling is 400,000 bytes of UTF-8 text.

**`tools`** is an array of tool configurations. An entry is one of three kinds: the built-in agent toolset, an MCP toolset, or a custom tool. The limit of 256 tools applies to the agent as a whole, counted across all toolsets, and not to each toolset separately. The built-in kind is marked `type: "agent_toolset_20260401"`. It enables or disables groups of built-in tools, and its optional `configs` array carries overrides for individual tools.

**`skills`** lists the skills available to the agent. A skill that a user created is a custom skill, and its entry has `type: "custom"`. The `skill_id` is the skill's tagged ID, which looks like `skill_01XJ5...` and is 1 to 64 characters long. A `version` may be added as a string or null.

This excerpt of a request body uses all three parameters, with the skill ID abbreviated:

```json
{
  "model": "claude-opus-5-5",
  "system": "You review pull requests and explain each finding.",
  "tools": [
    { "type": "agent_toolset_20260401" }
  ],
  "skills": [
    { "type": "custom", "skill_id": "skill_01XJ5..." }
  ]
}
```

The toolset entry has no `configs` because no tool is overridden, and the skill entry has no `version` because that field is optional.